**Questions and answers on root-cause-capa data and output**

*Does this Claude for Manufacturing skill need a connector?*
It needs none and can run on exports alone. From Microsoft 365 it reads the consolidated dataset and the historian and inspection exports. The ERP, either Oracle NetSuite or Infor M3, provides lots, material receipts, the supplier and the purchase order. Maintenance history from the CMMS (the maintenance system) arrives through `data-consolidate`, and the nonconformance report (NCR) comes from `ncr-writeup`.

*Why are some inputs not taken from the consolidated dataset?*
Two are read raw by design. A high-frequency sensor trace is not carried on any workbook tab, so the historian export is read directly. A computed control chart requires each measurement as the gage wrote it, before normalization, so the inspection export is read directly too. The dataset remains the authority on which lot and which work order.

*What happens to unresolved items on the NCR?*
The skill tells Claude to keep them visible in the 8D corrective action report. When the scope has `qty_suspect_is_minimum`, D2 and the customer pack show "at least N." When the NCR is `escape_possible`, D3 keeps the shipment check open. A null `qty_found` is left null, along with its reason.

*Will it name the root cause?*
It never gives a single unqualified verdict. Under the rule "Rank, do not conclude," it returns candidate causal chains with both supporting and contradicting evidence. The skill argues that a wrong cause stated confidently ends the investigation and leads to a failed fix, which makes it worse than a ranked list.